A tabletop campaign assistant accumulates hours of dialogue. Its author tried asking the API to condense older turns, and the request came back as a 400.

The assistant uses Message Threads, the Claude Messages API beta (header `message-threads-2026-08-12`) that stores a conversation server-side. Threads don't support compaction, meaning replacement of earlier turns with a summary, and that includes compaction on demand. A request with `thread` returns a 400 if it sets the `compaction` parameter. It also returns a 400 if it sends a `compaction` block with the `compact-2026-09-04` beta header.

A thread is append-only, so its earlier turns can't be swapped out. To compact, start a new thread from a summary. Write the campaign summary in the assistant's own code, then send it as an ordinary message in a new request with `"thread": {"type": "create"}`, along with `system` and `tools`. Play continues from that response's `id`.